Must a lead agent choose between a budget helper and duplicates of itself? The builder of a conference-programming tool assumed so. She registered a second, identical lead agent so that she could list it by ID beside the helper that reads speaker bios.

The duplicate is unnecessary. In a Claude Managed Agents (beta) `multiagent_20261001` block, the `subagents.predefined_agents` roster accepts agent ID strings and the `{"type": "self"}` entry in the same list. With the Python SDK, where `worker` came from an earlier `client.beta.agents.create` call:

```python
multiagent = {
    "type": "multiagent_20261001",
    "subagents": {"type": "enabled",
                  "predefined_agents": [worker.id, {"type": "self"}],
                  "inline_agents": {"type": "disabled"}},
    "workflows": {"type": "enabled", "predefined_agents": [worker.id],
                  "inline_agents": {"type": "disabled"}},
}
```

Pass this as `multiagent=` when creating the lead. The ID entry runs on the worker's own `model`, `system` and `tools`. The `self` entry gives a copy with the lead's model, system prompt and tools, minus the ability to delegate further.